**Q: I'm new to legal AI, and the thing that worries me is a model making things up. How did Law&Company deal with that in SuperLawyer?**

Law&Company treated minimizing AI hallucination, meaning made-up or unsupported output, as crucial, because the legal work SuperLawyer handles touches citizens' fundamental rights. According to Anthropic's case study, the company implemented a Retrieval Augmented Generation (RAG) system for its Claude-powered assistant. With RAG, Claude can reference relevant legal data before it writes a response. The case study also credits Claude's function-calling capabilities with helping organize information in the sequence that each unique user request needs.